# The path of an image from an MCP tool to application code

The Model Context Protocol (MCP) lets a server expose tools to Claude, and some of those tools answer with a picture, such as a chart or a screenshot. The MCP connector, a beta feature of the Messages API, calls remote MCP servers on the developer's behalf and can carry those pictures. The path has four stages.

**The request opts in.** It sends `mcp-client-2026-11-21` in the `anthropic-beta` header, and no other MCP beta header goes with it.

**Claude sees the image first.** The API passes the picture to Claude before any application code has a chance to look at it. A picture can hold text written to steer Claude, an attack called indirect prompt injection. For that reason, only trusted servers should be connected.

**The response carries the image.** It sits in the `content` of an `mcp_tool_result` block as base64 data, and `text` blocks may appear beside it:

```json
{
  "type": "image",
  "source": {
    "type": "base64",
    "media_type": "image/png",
    "data": "iVBORw0KGgoAAAANSUhEUgAA..."
  }
}
```

The position of the result block varies, because `mcp_tool_listing` blocks, which record a server's tool list, can open the response. Code locates the result by looking for `type` equal to `mcp_tool_result`.

**Sometimes a placeholder arrives in place of the image.** The API may leave an image out. Claude and the developer then both get a `text` block at that spot saying that an image was omitted, and the response carries on. The phrasing of this notice is subject to change, so a parser reads each block's `type` before treating the block as an image.